DNS and the Kubernetes API server are the connections that both kinds of non-tunnel pods in the Claude Enterprise MCP tunnel Helm chart require, and a cluster with default-deny egress calls for custom rules that allow them. One kind also has to reach either the forward proxy or `api.anthropic.com` on port 443, and that kind is labeled `setup`. The kind with only the two shared needs is `cert-renew`. Custom rules pick out each kind through the label `app.kubernetes.io/component`.